**Does `workspace_id` select or verify the workspace?**

`workspace_id` in an Anthropic Terraform provider block normally verifies. The credential decides where the provider acts, and if that workspace differs from the one named in the block, the provider stops with an error. One kind of credential reverses the relationship: a personal key or service account key that is scoped to the organization. Such a key acts in whichever workspace `workspace_id` names, and the provider reports an error if the key isn't able to use that workspace.